Scoring an AI agent's runs against standards of one's own choosing is one half of a feature described in Gumloop's Claude Marketplace listing. The other half belongs to the agents: in the listing's words, "Agents review their runs and improve how they work." Gumloop, an AI agent platform marked "Powered by Claude," groups both under the name "Self improvement."